After a project changes its dependency from `anthropic-java` to the core artifact alone, some Anthropic Java SDK classes remain available and others don't. The clients that work with any HTTP client stay, because `anthropic-java-core` exposes `AnthropicClient`, `AnthropicClientAsync` and their implementation classes. The OkHttp-based entry points are no longer there. Those two classes, `AnthropicOkHttpClient` and its asynchronous counterpart `AnthropicOkHttpClientAsync`, belong to the artifact named `anthropic-java-client-okhttp`.